A hotel group's developer wrote a quick MCP server that looks up room-maintenance tickets. It has no sign-in, because only machines on the office network could ever call it. Now managers want to ask about tickets from claude.ai, and the developer hopes to connect the server as it stands.

An MCP tunnel in Claude Enterprise can reach internal MCP servers, but each server must meet three conditions: it uses the Streamable HTTP transport, it requires OAuth, and it fits the limits for MCP servers.

The ticket server fails the second condition, so the developer has to make it require OAuth before giving it a route in the tunnel stack. The stack's proxy doesn't authenticate its caller, which means any process able to reach the proxy can reach the MCP servers behind it. The transport and the limits need checking too.